**Q: What triggers recount, dismiss and queue in the PR review crew's review.yml?**

These are three of the five jobs in the GitHub Actions workflow of the pull request review crew, from anthropics/claude-quickstarts, and each responds to a different event. The recount job runs on each review and on each edit of the pull request. In enforce mode it counts approvals again, and in any other case it does nothing. The dismiss job starts when someone posts a comment that begins with `/crew dismiss`, the command for setting a finding aside. The queue job runs in a merge queue. The remaining two jobs, crew and write, do the review and record its results.